**Q: We'd like to stay all-Haiku. With Claude Haiku 4.5 doing the work, which Haiku can play advisor?**

Only Claude Haiku 5.5 (`claude-haiku-5-5`). The beta advisor tool has an executor model perform the task and consult an advisor model for guidance, and each executor accepts a specific set of advisors. For a Claude Haiku 4.5 executor, Haiku 5.5 is the sole Haiku entry in that set.

Claude Haiku 4.5 does appear as a supported model for the advisor tool on the Claude API and on Claude Platform on AWS, which can suggest it may fill both roles. It can't advise a Haiku 4.5 executor, though, and that invalid pair returns a `400 invalid_request_error`. In general, an advisor must be at least as capable as both the executor and Claude Sonnet 4.6.